Before release, a QA engineer named Wen needs proof that a crash in the command checker really stops the agent's shell command.

The checker is a Claude Agent SDK `PreToolUse` hook, a callback that runs before a tool call, registered on `Bash` with `on_failure="block"` (Python Agent SDK v0.2.177 or later; TypeScript uses `onFailure: "block"` from v0.3.317). To test it, Wen makes the callback raise an error and asks Claude to run a Bash command:

```python
async def check_policy(input_data, tool_use_id, context):
    raise RuntimeError("simulated crash")

options = ClaudeAgentOptions(
    hooks={
        "PreToolUse": [
            HookMatcher(matcher="Bash", hooks=[check_policy], on_failure="block")
        ]
    }
)
```

The test passes when the tool result includes `failed; blocking because onFailure is "block"`. Claude doesn't see the callback's error text, so the words "simulated crash" never reach it.